When work done with Claude calls for a browser, Claude Cowork has one included, known as the built-in browser. A person collaborating with Claude on a long-running task or in a shared workspace can use it as part of Cowork. For Team and Enterprise plans, the Claude Help Center separately covers how to set up browser use.